**Telling the Claude API which RBAC Group to update**

A rename request to the Claude API identifies its target group through the URL, not through the request body. To update the group `rbac_group_012rppKaSVsmTo6NqRDXQXNF`, the request is:

```
POST /v1/organizations/rbac_groups/rbac_group_012rppKaSVsmTo6NqRDXQXNF
```

That final segment is a string containing the group's ID, and the Update RBAC Group endpoint calls this path parameter `rbac_group_id`. Only Claude Enterprise organizations can make the call. Groups with source type `"scim"`, meaning an identity provider provisioned them, cannot be modified this way.